Before a planned freeze, an architect's 3D-rendering service considers halting its scene-preparation agent for an hour. The developer pictures something like a laptop going to sleep: a preview server in one session, a log from the morning, and half-finished renders saved outside the workspace would all be waiting afterward.

A pause on a self-hosted Claude Managed Agents server doesn't work that way. It ends the sandboxes of the agent's sessions, and idle sessions are included. It also ends the sandboxes of coordinators' sessions where the agent is running a command, so a coordinator agent that delegates to this one can lose its sandbox too.

Unpausing doesn't bring back those sandboxes' processes, their logs, or their files outside a `/workspace` volume. In this case the preview server, the morning's log, and any renders stored outside `/workspace` would be gone.